**Q: When a workload trades its OIDC token for Anthropic credentials, how do I find out which rule let it in and which account it asked to act as?**

Read the `event_data` object on the `platform_federated_authentication` activity in the Claude Compliance API feed (`GET /v1/compliance/activities`). It can include:

- `federation_rule_id`: the federation rule that matched the request, e.g. "fdrl_01HXZ4J2N8K5P7R9T3V6W1Y4M0".
- `issuer_id`: the registered identity issuer for the request, e.g. "fdis_01HXZ4H5M3K8P1R7T9V2W6Y4N0".
- `requested_service_account_id`: the service account the caller requested to authenticate as, e.g. "svac_01HXZ4...".

`event_data` itself is optional and may be null, and the same holds for each of these three fields. The service account ID reflects what the caller asked for, so check `status.outcome` to learn whether the exchange succeeded or was denied.